**Questions about injecting a follow-up message: C# and Ruby tool runners**

The tool runner is a beta helper in the Claude API SDKs that executes Claude's tool calls and keeps the conversation history. These answers cover adding a user message partway through a run.

**How do I set up the loop in C#?**
Call `client.Beta.Messages.ToolRunner(new MessageCreateParams { Model = Model.ClaudeOpus5_6, MaxTokens = 1024, Messages = [...] }, [getWeatherTool], maxIterations: 10)`, where `getWeatherTool` is your tool and the model is Claude Opus 5.6. Consume it with `await foreach (var message in runner)`.

**What do I push in C#?**
Three messages: the assistant turn, the tool result, and the follow-up. First locate the tool call with `block.TryPickToolUse(out var toolUse)` across `message.Content` and store it as `toolUseBlock`. When `message.StopReason != "tool_use"` or no block exists, `continue` and change nothing. Otherwise:

```csharp
var toolResult = new BetaToolResultBlockParam(toolUseBlock.ID)
{
    Content = await getWeatherTool.ExecuteAsync(toolUseBlock, default),
};

runner.PushMessages(
    new BetaAssistantMessageParam
    {
        Content = new BetaMessageContentParam(
            JsonSerializer.SerializeToElement(
                message.Content.Select(block => block.Json).ToArray()
            )
        ),
    },
    new BetaUserMessageParam { Content = new List<BetaContentBlockParam> { toolResult } },
    new BetaUserMessageParam { Content = "Please be concise in your response." }
);
```

**Must I rebuild the turn in Ruby as well?**
Not when you step with `next_message`. That method gives turn-by-turn control, and it has appended the assistant message and tool result before it hands back the response. You add only the new message, and you can alter parameters in place:

```ruby
message = runner.next_message
runner.feed_messages({role: "user", content: "Also check Boston."})
runner.params.update(max_tokens: 2048)
```

Here `runner` comes from `client.beta.messages.tool_runner(...)`. Note that `feed_messages` takes a splat of messages, not an array.